An upgrade of the `anthropic` Python SDK to 1.x may turn up lines like `r.http_response.iter_bytes()` and `r.http_response.json()` on `.with_raw_response` results. They were written that way because the 0.x `LegacyAPIResponse` had no direct JSON or iterator methods. Such lines can stay, since `r.http_response` remains available. Anyone who prefers shorter code can switch to the methods that `APIResponse` and `AsyncAPIResponse` offer directly: `json()`, `iter_bytes()`, `iter_text()` and `iter_lines()`.

```python
# 1.x, sync client
r = client.messages.with_raw_response.create(...)
for line in r.iter_lines():
    print(line)
```